**Worst case: the CDN itself turns hostile. Doesn't our own CA save us?**

We bring our own certificate authority (CA) to our Claude Enterprise MCP tunnel, so I believed an intermediary could never read tunnel requests.

**Answer:** That protection holds against a system that only forwards or logs the hop from Anthropic to your proxy. A compromised content delivery network (CDN) can do more. It can steal both the connect token and the setup token in transit, or steal the claude.ai session of an Owner, who can create both tokens. Either is enough to add a CA to your tunnel. The TLS session doesn't stop that CDN from adding its own CA and receiving your requests, which can include OAuth tokens.